Step 1a of the earnings-analysis skill's workflow (anthropics/financial-services), "Search for Latest Earnings Release," gives Claude four mandatory steps. First, write down today's date explicitly, for example "Today is October 29, 2024." Second, search for "latest earnings." Third, verify the date of the release that was found. Fourth, identify the quarter by reading the title or headline and the release date on the document itself.